**Briefing: Investment and Portfolio Partners of Claude for Financial Advisors**

Anthropic's page for Claude for Financial Advisors, its offering for financial advisory teams, carries statements from four companies about investment products, data and analytics. Every claim below is the company's own.

**BlackRock.** The firm calls its work with Anthropic an important step in a broader effort to bring its portfolio intelligence and asset allocation expertise to more advisors. Its stated method is to make its institutional-quality portfolio analytics more accessible. The aims it lists are helping advisors scale their business, build better portfolios and spend more time on client relationships.

**Vanguard.** According to Vanguard, its integration with Claude expands access to Vanguard investment solutions. It says this frees up advisors' time to deliver more personalized service.

**iCapital.** This statement starts from a trend, namely that private markets are becoming a larger part of client portfolios. iCapital says it combines a comprehensive marketplace with the data and infrastructure to manage specialized investments, and that connecting that data through Claude "helps turn investment intelligence into actionable insights."

**Addepar.** Investment professionals rely on Addepar's data and intelligence foundation to manage nearly $10 trillion in assets, the company says. It describes its collaboration with Anthropic as bringing its understanding of sophisticated investment portfolios into Claude, so that clients can reach Addepar's portfolio intelligence wherever they work.